Site reliability engineer Pavel had a remote task running a test suite, several helper agents reviewing code, and a repeating check on a deploy. Its machine expired, and after reopening it he has no idea what to restart.

When a Claude Code cloud session's VM has been reclaimed and the session is reopened from claude.ai/code, Claude Code tells Claude which shell commands stopped. It also tells Claude which subagents stopped, and which of those can be resumed instead of started over. Pavel asks Claude to rerun the test command and to continue the subagents' work. Session-scoped scheduled tasks are not restored, so for the deploy check he either asks Claude to schedule the task again or reruns his earlier `/loop` command.